Hana's monorepo holds a dozen services, and most should count toward one shared claude.ai Project in usage reports, while `services/payments` needs its own. She has been copying the same settings into every folder. With Claude Code v2.1.339 or later, two files are enough.

She sets `attributionProject` in the checkout root's `.claude/settings.json`, then overrides it in `services/payments/.claude/settings.json`:

```json
{
  "attributionProject": "4b1d7e2a-9c3f-4e8a-b6d1-2f5a7c9e0b13"
}
```

When Claude Code starts in a subfolder of a Git checkout, that subfolder's Project takes precedence over the root's. If the subfolder sets none, Claude Code can use one from `.claude/settings.json` in the folders above, up to the root, which it doesn't do for other keys.

On Linux and macOS, the repository's files above the starting subfolder are skipped if another operating system account owns the repository. Using the key from repository settings also requires trusting the folder, or one above it whose trust covers it.